A folder that Claude should read and search but leave unchanged can be marked that way in a third-party (3P) Claude Desktop deployment. Cowork then blocks writes and directs Claude to save modified copies in the session outputs folder. Coverage was narrower elsewhere when this shipped in v1.26832.0 on 2026-08-06: the Code tab applied it just to Claude's file tools, and neither SSH sessions nor Bash in the Code tab enforced it yet. To mark a folder, set `mode` to `ro` on its `allowedWorkspaceFolders` entry; omitting `mode` leaves the folder read-write.